**Q: Can a Managed Agents coordinator get a second opinion from a stronger model without me building a whole extra agent?**

Yes. The roster inside the coordinator's `multiagent` field (Claude Managed Agents, beta) accepts one kind of entry that isn't an agent: an advisor. It names a stronger model that the coordinator can consult in the middle of a turn. In Python, you pass this to `client.beta.agents.create`:

```python
multiagent={
    "type": "coordinator",
    "agents": [
        prospect_researcher,  # ID of a specialist agent
        {"type": "advisor", "model": "claude-opus-5"},
    ],
}
```

Keep its limits in mind. The advisor has no tools, and it can't be spawned or messaged the way a subagent can. Work that needs web search or file access belongs with a specialist agent, while the advisor supplies guidance.